For catching up on channels, a user might ask "Summarize the latest activity in #product" or "Create a digest of #eng and #sales this week". A search on a topic could be phrased as "Find discussions about Q3 planning". Writing tasks are shown by "Draft an announcement about the new release" and "Generate my standup update from yesterday's activity". All five are example prompts suggested in the marketplace listing for the Slack plugin, which connects Claude Cowork to a Slack workspace.